`enabled` and `permission_policy` are two optional fields of `BetaManagedAgentsMemoryToolConfigParams`, the configuration override for a specific memory tool in Managed Agents on Amazon Bedrock. The `enabled` field is a boolean or null, and it sets whether the tool is enabled and available to Claude. The `permission_policy` field, which can also be null, sets the permission policy for that tool. Each of the two overrides the `default_config` setting.

```json
{
  "name": "memory_delete",
  "enabled": false
}
```